**How `claude-opus-4-8` becomes `us.anthropic.claude-opus-4-8`**

That mapping comes from a built-in catalog that translates model names automatically for each upstream provider. Three situations call for a `models` block in the configuration: provisioned-throughput ARNs, regions outside the US, and the Opus 5.6 and Sonnet 5.6 models. An administrator who wants Claude Code users to see only chosen models writes a `models:` list and switches the catalog setting to false. The setting is `auto_include_builtin_models`, which is `true` in the minimal `gateway.yaml` for Claude apps gateway.